**Q: How do I pull the notices Anthropic has sent my organizations through the Compliance API? And will I see all of them?**

Call List Review Notices in Anthropic's beta Compliance API:

```
GET /v1/compliance/review/notices
```

The endpoint lists Anthropic's notices to the organizations that your API key can reach, and by default the newest notices come first. You won't necessarily see every notice, because there is a second condition tied to cases. Each notice has a `case_ids` field, and the notice is returned only if your API key can read every case in that field. If the key can read some of a notice's cases but not all of them, that notice is left out of the list.